**Keeping a Windows export limited to Claude's data**

An export of Claude Office add-in data from a Windows PC contains only Claude's data apart from one folder. The top level is the signed-in Office account and the next is the website, but the browser's localStorage cannot be split that way, since all origins (web addresses by scheme, host and port) on a profile share one LevelDB store. The script in Anthropic's `claude-for-msft-365-install` plugin copies all of it and reports its size each time, even when run without arguments as a preview. Where data policy rules this out, remove the folder named `Local Storage`.